The page at claude.ai/code/projects/browse serves as the check that Projects are on for a Team or Enterprise organization. If it shows a **New project** button, the feature is enabled. Projects, in public beta, let Claude coordinate related tasks as threads from one conversation, and an Owner turns them on through the **Cloud sessions**, **Chat and Cowork unified**, and **Project coordinator** organization settings.